**Avoiding a half-written token file during rotation**

*Agent might read its credentials mid-write. Python, Linked billing customer token. Fix?*

Write a new file with mode `0600`, then rename it over the old one, so the agent never reads half a file. This is the pattern for updating a customer's OAuth access token in a sandbox under Linked billing (Claude Platform OAuth, beta). Run it in the sandbox as the agent's user. `tempfile.mkstemp` creates the `0600` file in the same directory, and `os.replace` does the rename:

```python
import json
import os
import tempfile
from pathlib import Path


def write_credentials_file(
    config_dir: Path, profile: str, token: str, expires_at: int
) -> None:
    """Run this in the sandbox, as the agent's user."""
    credentials_dir = config_dir / "credentials"
    credentials_dir.mkdir(mode=0o700, parents=True, exist_ok=True)
    body = {"type": "oauth_token", "access_token": token, "expires_at": expires_at}
    handle, temporary_path = tempfile.mkstemp(dir=credentials_dir)  # mode 0600
    with os.fdopen(handle, "w") as temporary_file:
        json.dump(body, temporary_file)
    os.replace(temporary_path, credentials_dir / f"{profile}.json")
```